A teaching assistant is helping a room of students work through Anthropic's agent-sdk-workshop repository. One student has opened the `02-breakouts/00-warmup` folder and asks how to launch the exercise that connects the guided demo to the hands-on ones.

The answer is the repository's `workshop` command, given the word `breakout` and the exercise name:

```bash
./workshop breakout 00-warmup
```

This runs the warmup breakout, which is the company-briefing agent from the guided demo, assembled from chosen tool categories, chosen sub-agents and an editable system prompt. The name includes the numeric prefix, so the argument is `00-warmup`.

The student will use this command several times. The warmup's exercises involve changing the configuration, for example removing `"memory"` from `TOOL_CATEGORIES`, and then re-running the agent to see how its behavior differs.